**Q: Our Claude Code setup came with a plugin marketplace already loaded, and I'd really like its contents changed. Updating it myself gets me "Marketplace '<name>' is seed-managed." So who can actually change it?**

Go to the person who maintains the seed image and ask them to update it. That is the route for changing what a seed-managed marketplace contains.

The reason lies in how it was set up. A marketplace is a catalog that Claude Code installs plugins from, and yours was pre-populated by an operator through `CLAUDE_CODE_PLUGIN_SEED_DIR`. Claude Code treats a marketplace of that kind as read-only, so the update commands won't help from your side: `claude plugin marketplace update <name>` fails on it, and a bulk `marketplace update` skips it while updating the others.